**Our metrics count every `agent.thread_message_received` as a subagent report. Since we started reading child thread streams in Claude Managed Agents too, the count includes things that aren't reports. What went wrong?**

The event name doesn't mean "a subagent reported". In Claude Managed Agents (beta), message direction is named relative to the session thread whose stream you are reading. `agent.thread_message_received` means a message arrived on this thread from another thread, and `agent.thread_message_sent` means this thread sent one.

On the primary thread, the session-level stream, a received message is a subagent's report or question. On a child thread's own stream, the task that the primary thread's agent delegates is also an `agent.thread_message_received` event, because the child is the one receiving it. Record which stream each event came from, and count reports from the primary stream.